The `database_design` element of `BUILD_PLAN_TEMPLATE.md`, in the archived anthropics/riv2025-long-horizon-coding-agent-demo repository, asks for different details depending on the database. For DynamoDB it wants the table name, partition key, sort key and GSIs (global secondary indexes). For SQL databases it wants tables, columns, relationships and indexes. It also asks for access patterns, meaning how the data will be queried. When DynamoDB single-table design is used, it advises defining partition key and sort key patterns for each entity, with this example:

```
PK=PROJECT#id, SK=ISSUE#id
```